An immediate Claude API response with an empty `content: []` array and `stop_reason: "max_tokens"` is the expected result of warming the prompt cache, not a failure. The `usage` block is filled in, and it shows where the cost falls: `cache_creation_input_tokens` is charged as an ordinary cache write, while no output tokens are billed. The request that produces this response is the pre-warm call, sent with `max_tokens: 0`.